**How to Check a SQL Join Before Sharing Results, Following `/validate-data`**

The `/validate-data` skill, part of the data plugin in Anthropic's knowledge-work-plugins repository, names a pitfall called join explosion: a many-to-many join silently multiplies rows, which inflates counts and sums. These steps combine the skill's advice on that pitfall with items from its pre-delivery QA checklist.

1. **Confirm the join type.** The checklist's calculation checks ask whether the JOIN types are appropriate (INNER vs LEFT) and whether many-to-many joins have inflated counts.

2. **Count rows before and after the join.** The skill says to do this after every join.

```sql
-- Check row count before and after join
SELECT COUNT(*) FROM table_a;  -- 1,000
SELECT COUNT(*) FROM table_a a JOIN table_b b ON a.id = b.a_id;  -- 3,500 (uh oh)
```

3. **Investigate any increase.** When the count goes up, find out whether the relationship is really 1:1 or is 1:many.

4. **Count entities distinctly.** When counting entities through a join, write `COUNT(DISTINCT a.id)` in place of `COUNT(*)`.

5. **Add up the parts.** Subtotals should sum to the whole where that is expected. If they don't, explain why; overlap is one possible reason. Confirm as well that each metric matches the way stakeholders define it, and note any deviation.

6. **Run the reasonableness checks on the output.** Compare key numbers with dashboards, previous reports and finance data. See that total revenue is of the right order of magnitude and that user counts agree with known figures. Look for values outside a plausible range, such as negative revenue or percentages outside 0 to 100%, and for unexplained jumps or drops over time. Test the boundaries too: empty segments, zero-activity periods and new entities.